**Base input cost of the default browser toolset**

The `browser_toolset_20260801` entry, which turns on Claude's browser use tool, has a fixed input cost each time it appears in a request's `tools` array. With its 27 default member tools, such as `navigate`, `read_page` and `screenshot`, that cost is roughly 6,600 input tokens. Claude Sonnet 5 uses about 6,670, and every other supported model uses about 6,610. The tokens pay for the member tool definitions and the tool use system prompt.

```json
"tools": [
  { "type": "browser_toolset_20260801" }
]
```